The social studies reference file `references/social_studies.md`, part of the `k12-lesson-differentiation` skill in Anthropic's k12-teacher-skills GitHub repository, supplies a template for the teacher plan document. That document carries `id: teacher_plan`, is capped at 3 pages, and takes the title "Differentiation Plan: [Lesson Title]". Its sections appear in a fixed order: Learning Objective, Differentiation Overview, Tier Design, Formative Check, Anchor Activity, Flexible Grouping, Why this works (1), Why this works (2) and Next Steps.